A user of TRES Finance may have the wrong token, and announcing the connected organization at the start is meant to keep such a mistake recoverable. For that reason Claude is instructed to call `get_viewer` first and say "You're connected to {orgName}." with the organization's name filled in. The instruction comes from tres-invoice-bill-matching, the skill in the TRES Finance plugin for Claude Code that closes ERP invoices and bills against blockchain transactions.